Your application can step away from a multi-hour agent task and come back without rebuilding the conversation or the working files. The history, the state of the sandbox and the outputs are held on the server side, so work resumes cleanly after the pause. This is how sessions behave in Claude Managed Agents, Anthropic's beta agent harness, which is stateful by design. The stored transcript does not go away when the task ends; it remains until you delete it.